The `org:admin` scope has to be on the OAuth bearer token of every request to the Workload Identity Federation (WIF) endpoints of the Claude Admin API. Anthropic grants it only to users and service accounts that hold the admin role. Its reach is the whole organization. If the credential is bound to a workspace, these endpoints ignore that binding, so the binding does not narrow what the token can touch there.